The Compliance API scope `read:compliance_user_data` gives a key very wide read access: every chat, every file, and every project in the organization. The scope matters for claude.ai project tags (a beta feature on Claude Platform) because the Compliance API's List projects endpoint requires it, and that endpoint is one place to look up project IDs. An organization that uses the Compliance API this way should give the scope its own separate key. It should not be added to the key that sets project tags.